**I'm on my company's Claude Team plan and there's no way to connect anything in the connectors directory, just a "Request" button. Is something broken?**

Nothing is broken. On Claude Team plans, members who don't have permission to enable connectors see **Request** on each directory connector in place of a connect action. Selecting it sends the request to your organization's Owners, and the button changes to **Requested** for as long as the request is pending. An Owner can enable the connector for the organization or dismiss the request. Claude shows you the outcome the next time you open the connectors directory, so check there for the decision.